**Letting Claude continue after your code runs its tools**

For Claude to carry on with tool output in hand, the follow-up Claude API request must contain the whole exchange. The prior messages stay, Claude's response `content` goes back exactly as received under the `assistant` role, and a `user` message follows with `tool_result` blocks produced by running each named tool on its `input`. The `tools` parameter matches the original request. Whenever the reply again stops with `stop_reason` equal to `tool_use`, the cycle runs once more. This cycle is the hand-written client-tool loop.